**Q: Ableton Knowledge v0.8.1: what changed?**

The Claude marketplace listing for Ableton Knowledge, Ableton's experimental plugin for asking Claude about its products, names four changes in version 0.8.1:

- It added the ability to search official release notes for any product.
- Knowledge base results became more accurate, with clearer article titles.
- Answers got better; the listing says simply "Better answers".
- Video tutorial search improved.

These are the listing's own claims about the release. Alongside them, it continues to call the plugin a prototype whose results may be incomplete, outdated or incorrect.